`/rewind` in Claude Code, also reachable by pressing Esc twice, steps the conversation back to a point before a bad turn. From there you rephrase the prompt with more specifics. This usually works better than replying with corrections, because an in-thread correction leaves the wrong attempt in context, where it can anchor the answers that follow.